**`SamplingMessageContentBlock` (MCP)**

`SamplingMessageContentBlock` is a union type in the Model Context Protocol (MCP) schema that lists the blocks a `SamplingMessage` may hold in its `content`. It has five members:

```ts
SamplingMessageContentBlock:
  | TextContent
  | ImageContent
  | AudioContent
  | ToolUseContent
  | ToolResultContent
```

The type is deprecated as of protocol version 2026-07-28 (SEP-2577) and remains in the specification for at least twelve months.